**Personal Claude plan. Do I need to switch memory on myself?**

No. On personal plans, Claude's memory is on by default. Memory is the feature that carries context from one chat to the next: Claude takes notes on what you tell it and uses those notes in later chats. Since it starts out enabled on a personal plan, Claude may already hold notes about you even though you never set anything up. To see them, open Settings and find the memory section, where you can read and edit what is there. You can also ask Claude in a chat to tell you if its memory is turned off.